The `cma-sandboxes` Helm chart, which runs self-hosted Claude Managed Agents sandboxes on Kubernetes, closes IPv6 egress from the sandboxes completely. None of its settings opens it. The reason is that a cluster's IPv6 ranges are usually global addresses, which no fixed except list (the list of ranges carved out of an allow rule) can name in advance.